Release notes for a mobile game are generated by a Ruby script that hands the week's changes to Claude. The studio's developer expected a plain string back, found a response object instead, and needs just the written notes on standard output.

The Anthropic Ruby SDK returns the reply from Claude's Messages API as content blocks under `message.content`. A block that holds written text belongs to the class `Anthropic::Models::TextBlock`, so an `is_a?` test filters the loop down to those blocks, and `block.text` gives the words to print.

```ruby
message.content.each do |block|
  puts block.text if block.is_a?(Anthropic::Models::TextBlock)
end
```

In this code, `message` is what `client.messages.create` returned. The namespace differs by one letter from the model constants: the block class sits under the plural `Anthropic::Models`, while Claude Opus 5.6 is named with the singular `Anthropic::Model::CLAUDE_OPUS_5_6`.